**Avoiding the download of the workspace and Claude CLI**

A device can skip fetching the workspace and the Claude CLI from Anthropic, but that depends on how Claude Desktop on third-party (3P) was installed. In deployments on Amazon Bedrock or Google Cloud's Agent Platform without the Enterprise Admin Console, devices with the standard installer keep making the download even after telemetry, updates, and the other switchable connections are turned off. The offline installer is what removes the need for it.